Years of shipment records sit in one Power BI table at the logistics company where Mateo works, and he would like to stop reloading the whole history every time. He needs a plan for loading only part of the data and a way to check that the pieces are correct.

Power BI calls this approach incremental refresh, and the Power BI Skills - Automations.app plugin in the Claude marketplace includes a skill for it: power-bi-incremental-refresh. The listing says its purpose is to "Plan incremental refresh policies, RangeStart and RangeEnd filters, and partition validation for Power BI." Those three items match Mateo's work: the policy governing the refresh, the RangeStart and RangeEnd filters that bound the rows being loaded, and validation of the partitions, the segments into which the table is divided. He adds the plugin from its marketplace listing with the "Add to Claude" link.